**Precedence rules for `disableDesktopLocalSessions`**

`disableDesktopLocalSessions` in Claude Desktop on 3P (third-party) turns off on-device Code sessions, and Claude Code has a managed setting of the same name. Setting the desktop key to `false` does not undo a `true` in that Claude Code setting. Placement matters as well: where a bootstrap server or the Admin Console delivers configuration, set the key in that configuration. It replaces the value from the MDM (device management) profile even if it omits this key.